**What should I actually write in CLAUDE.md for Claude Code? A checklist would help.**

`CLAUDE.md` is the briefing that Claude Code reads at session start, and five kinds of content are worth including:

- **Commands:** how to build, test, lint and run locally. Claude will execute these, so they have to be accurate.
- **Conventions:** naming, error handling, file layout, and "we use X, not Y" decisions.
- **Architecture:** about three sentences on the major pieces and how they communicate.
- **Hard constraints:** rules such as "never write to the production database from tests," "all API routes need auth middleware," or "do not edit `generated/`."
- **Known gotchas:** the issues that every new engineer trips on.